**Q: What goes in the `rules` list of a permission update? Plain strings?**

Each entry is a `PermissionRuleValue` object, not a string. In the Claude Agent SDK for Python, that dataclass describes one rule to add, replace or remove through a `PermissionUpdate`, the object used to change permissions from code. It has two fields: `tool_name` is a required `str`, and `rule_content` is an optional `str | None` that defaults to `None`.

```python
@dataclass
class PermissionRuleValue:
    tool_name: str
    rule_content: str | None = None
```

The rule itself carries no allow or deny setting. That comes from the `behavior` field (`"allow"`, `"deny"` or `"ask"`) of the enclosing `PermissionUpdate`, whose `type` is `"addRules"`, `"replaceRules"` or `"removeRules"`.